**Tunnel certificate endpoints (Claude API)**

Create Tunnel Certificate, List Tunnel Certificates, Get Tunnel Certificate and Archive Tunnel Certificate are four beta Organization endpoints of the Claude API. They all live under a tunnel's `certificates` path, and the get and archive operations add a `certificate_id` to pick out one certificate. All four are marked Deprecated in Anthropic's API reference.

```
POST /v1/organizations/tunnels/{tunnel_id}/certificates
GET  /v1/organizations/tunnels/{tunnel_id}/certificates
GET  /v1/organizations/tunnels/{tunnel_id}/certificates/{certificate_id}
POST /v1/organizations/tunnels/{tunnel_id}/certificates/{certificate_id}/archive
```